The interview panel meets in an hour to decide on Priya, and Tomás, the recruiter running the meeting, has not yet gathered the interviewers' feedback in one place. Afterward he will also need to record the outcome.

The `candidate-debrief` skill in the Greenhouse plugin for Claude handles both steps. It compiles an evidence brief for one candidate from Greenhouse scorecards. A request such as "prep the debrief for Priya" is the kind of phrase the skill is meant for. Once the panel has finished, Tomás states the decision, and the skill records it as a note or a stage move. It does so only after he confirms. The decision being recorded is the one the user states, and the plugin previews the write and waits for his yes.